Oleg inherited a Claude workflow from a colleague who left the translation agency. It seems to work, but he would like a second opinion on its weak spots before the team relies on it.

Anthropic's Complete Guide to Building Skills for Claude describes skill-creator, a skill for building and iterating on skills, as a reviewer too. In that role it flags common issues such as vague descriptions, missing triggers and structural problems. It identifies potential over- or under-triggering risks, meaning the chance that a skill loads for irrelevant queries or fails to load when it should. It also suggests test cases based on the skill's stated purpose.

Oleg asks skill-creator to review the inherited skill, fixes the issues it flags, and uses its suggested test cases as the starting list for his own checks.